`findFreeSlot()` in a dog-grooming salon's booking system returns a plain sentence: "Tuesday 14:30 is open." The developer wants the agent that requested the lookup to read it. With Claude Managed Agents, reached through `$client->beta` in the PHP SDK, such a function is a custom tool, and its output travels back to the session as content blocks. The sentence is wrapped in a text block, and the block sits in the `content` array of a `user.custom_tool_result` event.

```php
// $event is the agent.custom_tool_use event
$client->beta->sessions->events->send(
    $session->id,
    events: [[
        'type' => 'user.custom_tool_result',
        'customToolUseID' => $event->id,
        'content' => [['type' => 'text', 'text' => 'Tuesday 14:30 is open.']],
    ]],
);
```

Two cases change the flow. If the call's `evaluated_permission` is `deny`, the function must not run and no result is sent. If it is `ask`, confirm the call before the function runs.